**Q: I assumed plugin skills in Claude Cowork were fixed. I spent a while correcting my review drafts. Do I have to repeat those corrections next quarter?**

You don't, because a plugin skill in Claude Cowork is a starting point. You can customize it with your own practices and expertise, or save the work you've just done as a skill of your own. In the task where you made the corrections, send a prompt like this:

```
Make what we've done in this task so far into a skill, or edit the /performance-review skill with my feedback.
```

Here `/performance-review` is the review-drafting skill from the Human Resources plugin. After a few minutes of conversation, the skill runs with your standards from then on.